# One Operation, Three Front Doors: Update Session in Claude Managed Agents

A Managed Agents session can be modified with the beta Update Session operation, `POST /v1/sessions/{session_id}`. The operation is reachable directly at `api.anthropic.com`, on Claude Platform on AWS, and on Google Cloud (Anthropic managed). The reference curl examples for these three routes differ in three respects: the base URL, the way the caller authenticates, and the way the workspace is named.

Everything else stays the same. Each example sends three common headers:

- `Content-Type: application/json`
- `anthropic-version: 2026-10-21`
- `anthropic-beta: managed-agents-2026-04-01`

Each one also carries the same JSON body, which sets the human-readable title of the session:

```json
{
  "title": "Order #1234 inquiry"
}
```

The addresses are where the platforms diverge. On Claude Platform on AWS, the region is part of the hostname:

```
https://aws-external-anthropic.$AWS_REGION.api.aws/v1/sessions/$SESSION_ID
```

On Google Cloud (Anthropic managed), the hostname is `claude.googleapis.com` and a longer path comes before the API route:

```
https://claude.googleapis.com/v1/projects/$ANTHROPIC_GOOGLE_CLOUD_PROJECT/locations/global/workspaces/$ANTHROPIC_GOOGLE_CLOUD_WORKSPACE_ID/invoke/v1/sessions/$SESSION_ID
```

Both URLs end in `/v1/sessions/$SESSION_ID`, the same path used in the direct call to `https://api.anthropic.com/v1/sessions/$SESSION_ID`. A developer who already renames sessions through `api.anthropic.com` therefore keeps the payload and the three shared headers, and changes the address, the credentials and the workspace identification when targeting AWS or Google Cloud.